# Worked example: a bench scientist checks the policy before sharing work

A bench scientist plans to share her work with Claude. She follows the advice of AI Fluency for Scientists (beta), a Claude Academy course: read the privacy policy of any AI tool before sharing data with it.

She is not on a Team or Enterprise plan, so she uses the link to Claude's privacy policy. A colleague on either of those plans would give Claude the agreement covering that plan instead. In a new chat at claude.ai she pastes https://www.anthropic.com/legal/privacy and tells Claude to answer from that document only. Her questions are these:

```
1. How is my data used, and stored?
2. Is my data used to train models, and what choices do I have?
```

She asks for short answers with the policy's language cited, and she checks the quotes against the policy.

To see where her material goes, she sends a follow-up in the same chat, where Claude has already read the policy:

```
Make me a diagram of what happens to something I upload, according to this document.
```

At this point she knows what the provider does with her material, which is the question a privacy policy answers. Whether she can share a given piece of work is up to her institution, her funders and her data agreements, and their rules may be stricter than anything in the policy.

Her last step is a note to read the policy again from time to time, because policies change.